# Choosing a Publishing Path for the MCP Registry

The steps for listing a Model Context Protocol (MCP) server in the MCP Registry, which is in preview, depend on how the server is distributed.

**A TypeScript server shipped on npm.** This path needs Node.js, an npm account and, for GitHub-based authentication, a GitHub account. GitHub is one of multiple authentication methods that the Registry supports. Release the package on npm before publishing to the Registry, since the Registry keeps metadata and no artifacts.

**A PyPI, NuGet, OCI or MCPB package.** The overall flow is identical to the npm flow, with one substitution: ownership verification uses the mechanism of that package type. The package still has to be published before the Registry entry.

**A server available only at a public remote endpoint.** No package is needed. Node.js and the npm account drop out of the prerequisites, and so do two steps: adding the `mcpName` verification property to `package.json` and publishing to npm. The URL has to be publicly accessible. The metadata file, `server.json`, must contain `remotes` and may leave out `packages`:

```json
{
  "$schema": "https://static.modelcontextprotocol.io/schemas/2025-12-11/server.schema.json",
  "name": "io.github.my-username/weather",
  "title": "Weather",
  "description": "A remote MCP server for weather information.",
  "repository": {
    "url": "https://github.com/my-username/mcp-weather-server",
    "source": "github"
  },
  "version": "1.0.0",
  "remotes": [
    { "type": "streamable-http", "url": "https://weather.example.com/mcp" }
  ]
}
```

| Distribution | Package published first | npm account |
|---|---|---|
| npm package | Yes, to npm | Required |
| PyPI, NuGet, OCI or MCPB package | Yes | Not used for the package |
| Remote endpoint only | No package | Skipped |